**No text box appears when signing off**

Following a friend's description of claude.ai, a developer of an employee-training portal expects a question and a text box when he signs off on a security control. He gets neither and starts drafting a bug report.

He is attesting on the Security posture page in claude.ai, which records how the organization stands on a control. The written answer that can be saved with an attestation is its comment. If an organization cannot save comments, the page displays no comment box and asks for no answer.

Some data-handling settings can have this effect, such as those of a HIPAA-ready Enterprise plan. Such a setting applies even when the organization also uses customer-managed encryption keys (CMEK) or zero data retention (ZDR) for Claude Code. Before filing the report, he checks his organization's data-handling settings. Adding CMEK would not bring the box back.